**Q: Downtime row ends before it starts. What happens to it in the daily-production-report skill?**

Its minutes are treated as untrustworthy. The Claude for Manufacturing skill applies this to a row that ends before it starts (`end_before_start`) or whose duration disagrees with its own start and end (`duration_mismatch`). The flags come from the consolidated dataset, and when reading an export raw, Claude is told to test for them in code. The row's minutes are held out of every total and the minutes ranking, but it still counts as an event. The exclusion is stated beside the ranking with the row, as in "DOOSAN-PUMA-07, 4 Aug: ends 14:01 after starting 14:05, 56 minutes stated, not counted." No figure is ever picked for it.